**Code review: a TypeScript manual tool loop with eager input streaming**

The code under review streams a Claude API request with the TypeScript SDK. Its `write_file` tool sets `eager_input_streaming: true`, so input fragments arrive unbuffered. `render` and `writeFile` are the application's own functions.

```typescript
for await (const event of stream) {
  render(event);
}
let message;
try {
  message = await stream.finalMessage();
} catch (err) {
  return retry();
}
for (const block of message.content) {
  if (block.type === "tool_use") await writeFile(block.input);
}
```

**The `try` starts too late.** The SDK materializes tool input at `content_block_stop`, and unparseable JSON rejects whichever await is pending then. Because this code iterates events, that is the `for await` loop. Only code that skips iteration sees the rejection at `await stream.finalMessage()`. Put the loop and the final read inside one `try`.

**The `catch` is too broad.** A `RateLimitError` or `AuthenticationError` would be retried as though it were bad JSON. Handle the parse error alone, rethrow the typed API errors, and put a limit on retries.

**`stop_reason` is ignored.** A response that stops for anything other than `tool_use` may hold a half-written block whose input still parses. Run tools only on `"tool_use"`.

**Nothing validates `block.input`.** In a manual loop that job belongs to the developer: call `schema.safeParse(block.input)` and handle a failure exactly as invalid JSON.

**The failure path is missing.** After `finalMessage()` the code holds the `tool_use` block, so it should skip `writeFile` and send back a `tool_result` with the block's ID as `tool_use_id`, `is_error: true`, and this content, which lets Claude retry:

```typescript
JSON.stringify({ INVALID_JSON: rawInput }) // rawInput: the text received
```

Serializing with the JSON library escapes quotes in the bad input, which string concatenation would not.